Kofi has just been asked to draw a who-answers-to-whom sketch of the Model Context Protocol (MCP) project for new hires who will contribute upstream. His draft, pieced together from names seen in discussions, has no clear levels.

SEP-932, a Specification Enhancement Proposal created on 2025-07-08, gave the project a hierarchy of four levels: Contributors → Maintainers → Core Maintainers → Lead Maintainers. Contributors sit at the open entry level and Lead Maintainers at the top.

The hierarchical model was chosen because it was effectively how project decisions were already being made at the time. The proposal also said that governance would continue to evolve from there in the best interest of the project. Kofi can use the four levels in that order, labelled with the July 2025 date, since SEP-932 is a Final, historical record that leaves out later changes.